**`prompt_id` in hook inputs (Claude Agent SDK for TypeScript)**

`prompt_id` is a field in the input payloads that hooks receive in the Claude Agent SDK for TypeScript. Version 0.3.196 added it. Its purpose is correlation: a hook event carrying `prompt_id` can be matched with OpenTelemetry prompt-level events, so a consumer that collects both kinds of event can connect one to the other.